A developer at a small retailer wants Claude to show a revenue chart inside the conversation. The other in-chat panels she has built, a picker and a confirm dialog, report each click back to the chat, and she wonders what her chart has to send back.

It sends nothing. The `build-mcp-app` skill, in the mcp-server-dev plugin of the anthropics/claude-plugins-official repository, adds interactive widgets rendered inline in chat, and its widget-templates reference treats charts and previews as display-only widgets. These never call `sendMessage`, the method that the picker and confirm templates use to post a user message such as `Selected: ${it.id}` or `Confirmed.` In the reference's words, display widgets "render and sit there." Her widget receives the tool result in `app.ontoolresult`, draws it, and has no further job.